**Q: I assumed computer use in Claude Cowork was Mac-only and switched on by default. Am I missing something?**

Both assumptions are mistaken. Computer use in Claude Cowork and Claude Code, the feature that lets Claude operate your screen, mouse and keyboard, is supported on macOS and Windows. You have to enable it yourself in the desktop app settings, and the desktop app needs to be awake and running. Anthropic's setup instructions at the announcement added one more step: pairing the desktop app with the mobile app and handing off a task from your phone. Dispatch, the phone hand-off feature described in that announcement, was later retired in Claude Cowork.